A partner plans to cite a local rule if opposing counsel objects during tomorrow's questioning. The citation is in his outline, and he wonders whether he can rely on it as written.

It needs checking first. The outline produced by the `/deposition-prep` skill, in the litigation-legal plugin of Anthropic's claude-for-legal GitHub repository, carries a cite-check notice. It warns that the rule citations (FRCP 30, state equivalents, local rules, standing orders) and any case law in the outline were generated by an AI model. Each must be verified against Westlaw, CourtListener or the user's research platform, confirming currency and scope, before use at the deposition.

Source tags on each citation, such as `[Westlaw]` or `[web search — verify]`, show where it came from. Cites with a `verify` tag carry higher fabrication risk and should be checked first, so the partner starts there.